A clear deficiency that would block a candidate from the role scores 1 (Does not meet bar). Significant gaps requiring close management in the area score 2 (Below bar). Adequate evidence with some non-disqualifying gaps earns 3 (Meets bar), and specific, compelling evidence that clearly meets the bar earns 4 (Strong). The top score, 5 (Exceptional), means exceeding the bar as a top 10% hire for the competency. This five-point scale is the interview Scoring Rubric in the job-post-builder skill of Anthropic's small-business plugin.